A reviewer at a ski-resort booking platform is reading the older server configuration line by line before a rollback. In a list of audiences for agent tokens she finds the address of the service that issues OAuth tokens for the lift-pass tool, and she wonders if it matters.

It does. In self-hosted Claude Managed Agents, a workload authorization grant (beta) is a short-lived JWT that identifies an agent and is traded at an authorization server for an access token. If the old release's `agent_identity.direct.audiences` names that authorization server, an MCP server could offer an agent token there as a grant.

Check the setting for two values per authorization server and keep both out:

- its issuer URL
- its token endpoint

The rule covers every authorization server that the deployment uses for grants, so she repeats the check for each one.